`paused_reason` is the field of a Claude Managed Agents (beta) scheduled deployment that explains why its cron schedule is on hold. After a pause call, its value is `{"type": "manual"}`. When the platform pauses the deployment automatically because a run failed, `paused_reason.error.type` repeats the `error.type` of that failed run, for example `agent_archived_error`. An unpause clears the field.